**If risk detection pauses one of our agents overnight, will anyone hear about it? We host Claude Managed Agents ourselves.**

Yes, provided you've connected an SMTP server. On a self-hosted Claude Managed Agents server, risk detection notifies people by email, and it delivers that email through an SMTP server that you configure. Two events produce a message: risk detection pausing an agent, and a daily check finding new high-risk sessions.

Email is set up once, on the server, and it should be in place before you turn risk detection on. Your servers also have to run a release that includes risk detection, so upgrade all of them first. The messages go to every address in the `mail.recipients` setting.